The Chat tab in the Claude Duet (research preview) phone app holds your main thread, the ongoing conversation in which you type or record voice messages to the proactive agent. That thread stays in one place, so Claude Duet picks up where you left off. Chat is one of the tabs at the bottom of the screen, alongside Tasks and Make.